TinyFish, a cloud browser plugin in the Claude marketplace, monitors websites for changes. A user sets up a recurring monitor and points it at either a web page or a search topic. The listing names four purposes for such a monitor: price tracking, change detection, content updates, and alerts when something new appears.